A data engineer who collects batch results through the UI hears from teammates that the download option comes and goes between workspaces. She wants a record of what was reconfigured. The Compliance API keeps one: `GET /v1/compliance/activities` returns `ClaudeOrganizationSettingsUpdated` activities, and two separate entry types in their `updates` array concern the batches download UI. The type `batches_download_ui_visibility` records its visibility setting, whose value is `"all"`, `"none"`, `"selected"`, `"unspecified"` or null. The type `batches_download_ui_enabled_workspace_ids` records the IDs of the workspaces enabled for that UI, as an array of strings or null. A visibility change looks like this:

```json
{
  "type": "batches_download_ui_visibility",
  "previous_value": "all",
  "current_value": "selected"
}
```

The visibility entry holds no workspace IDs, so she checks both types, reading `previous_value` for the state before each change and `current_value` for the state after.